**Worked example: an email someone is nervous to send**

A person has written an email they feel anxious about and wants an AI's help before sending it. They share the draft, and then wonder what the AI now knows about them. This is one of the situations that the Claude Academy video "What does AI know about me?" is built around. Alongside nervous emails, it names medical questions and money worries as things people ask AI about but would not announce publicly.

*Where can the details go?* The video maps four places where shared information can end up and shows how information moves through them. For the person with the email, the useful starting point is that the answer is spread across several destinations.

*How long do the details last?* The tutorial's account is graded. Some shared information exists only for the length of the conversation. Some stays on inside the product afterward. A little of it might travel further still. The person can hold these three possibilities in mind when thinking about the contents of the draft.

*What can the person do about it?* According to the tutorial, each point along the route usually comes with a setting that gives the user control. The person's next move is to look for the relevant setting at each stage, keeping in mind that the tutorial describes such settings as the usual case and makes no promise that one is always present.